A school timetable planner had a 15-block conversation with Claude, and then an administrator added every teacher's availability, bringing the request to 35 blocks. The earlier text was processed again in full, and the developer wants to know whether the search for saved text can be made to continue.

With prompt caching in the Claude Messages API, each breakpoint (a block carrying `cache_control`) has a lookback window of 20 blocks. When no matching entry turns up in that window, checking stops, unless the request contains another explicit breakpoint, in which case checking resumes from there.

So the planner marks two blocks with `"cache_control": {"type": "ephemeral"}`: block 35 and block 15. The first window covers blocks 35 through 16 and finds nothing. The second starts at block 15 and finds the entry that the earlier turn wrote. A request can hold up to 4 breakpoints.